KYC/KYB (know your customer, know your business), entity resolution, screening and alert triage are the risk workflows that Dun & Bradstreet names when describing what teams can run through its Claude plugin. By the company's account, the business context behind that work is relationship-aware and comes from the D&B Commercial Graph™. The plugin making this claim in the Claude marketplace is D&B Risk Analytics.